If an OAuth 2.0 server you operate already guards your APIs, you don't have to run a gateway to let Claude in. Your server can take the identity token that Anthropic signs for Claude as an RFC 7523 JWT bearer grant and answer with one of its own access tokens, good for your APIs. Claude Tag supports this through the Authorization server connection type of Federated agent access.